# Design note: a two-stage plan for preserved thinking on Claude Opus 5.5

**Context.** A service calls Claude Opus 5.5 through the Messages API from an account created after August 31, 2026 (00:00 UTC), so preserved thinking applies. The API returns an error whenever the system prompt, tools or messages before a thinking block, Claude's encrypted reasoning from a prior turn, have been modified. The service currently summarizes history on the client and rewrites its tool list mid-session.

**Stage 1: temporary measure.** Opt in to dropping the affected thinking blocks. Modified requests then succeed, and Claude Opus 5.5 responds without seeing the removed reasoning. Because each response states which blocks were dropped, the service can log those reports to locate the code paths that edit context. This stage is kept short, since dropping blocks can significantly increase output tokens and is intended as a stopgap.

**Stage 2: stop editing history.**

1. Retire client-side compaction in favor of Compaction (beta), which can summarize older turns, retain the most recent turns word for word and produce its summary in the background while the agent works.
2. Route tool additions and removals through mid-conversation tool changes (beta), so that earlier turns remain untouched.

Both features are in beta, and their availability on Amazon Bedrock, Google Cloud Vertex AI and Microsoft Foundry must be checked before relying on them there.

**Expected result.** Once no code path modifies prior context, the drop option can be turned off. Keeping thinking blocks consistent also allows more frequent reuse of cached prompts, which reduces costs and shortens response time.